Fatima founded a tutoring startup and has two needs. She brainstorms lesson plans with Claude herself and wants more usage in those chats. She also intends to put a practice-question generator, powered by Claude, inside her company's app. She is looking for the one sign-up that delivers both.

Getting both takes two steps. First, Fatima signs up for a paid Claude plan, which brings enhanced chat features such as more usage and priority access during high-traffic periods on the web, desktop, and mobile. Second, she separately sets up access to the Claude Console, the developer platform that provides API keys, for the Claude API usage that her app will generate.

The subscription and the API usage are billed separately. If Fatima picks a Claude Max, Ultra, or Team plan, it includes monthly credits for the Claude API.